One of Amara's skills runs a slow database snapshot as it loads. She is happy to wait when she calls the skill herself, but not when Claude picks it up mid-task or a subagent pulls it in.

Claude Code's `PreSkillShellCommand` hook, available in v2.1.332 or later, runs before an injected command, meaning a shell command that executes while a skill loads. Its input includes `invoked_by`, with three values:

- `"user"`: the user typed the skill's name, or an Agent SDK app sent it
- `"claude"`: Claude or a session-scoped scheduled task invoked the skill
- `"other"`: anything else, such as a subagent that preloads the skill

Amara's script exits 0 when `invoked_by` is `"user"` and exits 2 otherwise, which blocks the snapshot while the skill still loads. A session-scoped scheduled task counts as `"claude"`, so it gets blocked too.